Checking an app's configured scopes is not sufficient when Zoom Phone recordings refuse to download; the token's own scope set has to be verified, and scope changes call for re-authorization. A fresh token should come from the app that owns the needed scopes. These steps apply when `download_url` answers 401/403 or when recordings and transcripts report `Invalid access token, does not contain scopes`. They appear under "Recording and Download URL Auth Errors" in "Forum-Derived Top Questions (Phone)", part of the partner-built Zoom plugin for Claude.